**I made a poster in CoDesign and now my team wants it as a looping video. Is there a way to ask for that without starting over?**

That is the job of the animate skill in the CoDesign plugin, which is listed in the Claude marketplace. The skill is meant for cases where an existing CoDesign design should move. Its description gives example requests that call for it: "animate this", "make it move", "turn this post/poster/carousel into a video", "motion version" and "make a loop of this". For a finished poster, a request to turn the poster into a video or "make a loop of this" fits those examples directly.